**Q: How do I find the commands for getting into or stopping a background session in Claude Code?**

Check the help output. Claude Code 2.1.251 added five commands to `claude --help`: `attach`, `logs`, `stop`, `respawn`, and `rm`.

```bash
claude --help
```

That version also made one message more specific. When you use `--resume` on a background session that is running, the message names the exact command to use, in this form:

```bash
claude attach <id>
```

You can take the command from the `--resume` message as written, without working out the `attach` syntax yourself.